**Q: Assuming I set strict permission policies, a workflow run can't start until I approve it, correct?**

No. In Claude Managed Agents (beta), permission policies govern the tools called by a run's agents, and they don't cover the act of starting the run. A workflow run is the background execution of a program that the agent writes to run many agents. You don't trigger it with a separate API call either: you describe the work in a `user.message`, and the agent decides whether a run is warranted and when to begin it. Your influence is through wording, in that message or in the agent's system prompt. You can ask the agent to describe its plan and wait for your go-ahead, but nothing enforces this, since no approval step exists before a run starts.